Switching between personal use of Claude and an employer's organization is done by clicking your initials or name in the lower left corner and using the menu there. This comes up when someone who signed up for Claude on their own with a work email later joins a Team or Enterprise plan. The existing personal account doesn't prevent an invitation, and once the person joins, they hold a personal account alongside a Team or Enterprise plan account.